To see a Claude Managed Agents (beta) reply build up live, the client must already be connected and opted in when the model request begins. Arriving later yields no preview of the event in flight. This Python SDK code opens the stream before sending the message:

```python
with client.beta.sessions.events.stream(
    session.id, event_deltas=["agent.message"]
) as stream:
    client.beta.sessions.events.send(
        session.id,
        events=[
            {
                "type": "user.message",
                "content": [
                    {"type": "text", "text": "Describe the repo in one sentence."}
                ],
            },
        ],
    )
```

The fragments, called event deltas, reach only the open connection that requested them, whether it reads the session-level stream or a session thread stream.